**A Bash command refused because the sandbox is off for the session**

A sandboxed Bash command that Claude Code refuses, saying that the sandbox is off for the session, signals that the sandbox could not start. Version 2.1.328 introduced this form of report on November 19, 2026, and it came with the next sandboxed Bash command. The change did not apply where `sandbox.failIfUnavailable` is set.